Deleting a transcript is your job in Claude Managed Agents (beta, header `managed-agents-2026-04-01`): sessions hold state, and their transcripts persist until you delete them. In terms of zero data retention (ZDR), the product is classed as not eligible. The single exception is running Managed Agents self-hosted under Legacy ZDR.